**Q: Is a `.env` file mandatory for the Rust MCP tutorial client? I already export my Anthropic key in the shell and figured it would error out without the file.**

The file is optional. The Rust client in the Model Context Protocol (MCP) "Build an MCP client" tutorial tries to load `.env` at the start of its `#[tokio::main]` entry point and ignores any failure:

```rust
#[tokio::main]
async fn main() -> Result<()> {
    // .env is optional; the key may come from the environment instead.
    let _ = dotenvy::dotenv();
```

Assigning the result to `_` throws it away, so a missing `.env` does not halt the program. When the file exists, its variables are loaded. When it doesn't, an `ANTHROPIC_API_KEY` exported in your shell serves the same purpose, because the client reads the key from the environment.